An events coordinator named Tomás wants a briefing sheet before each Zoom webinar: who signed up, who is speaking, and which polls are ready. His developer needs to know which permission allows those lookups.

In Zoom's classic OAuth scopes, as listed in the partner-built Zoom plugin's reference in Anthropic's knowledge-work-plugins repository, the answer is `webinar:read` ("View your webinars") or `webinar:read:admin` ("View all user Webinars"). Either scope, meaning a named permission for an app, covers List webinars, Get a webinar, List webinar registrants, Get a webinar registrant, List registration questions and List panelists. For audience feedback, both cover List a webinar's polls, Get a webinar poll and Get a webinar survey.

The same two scopes also include Get webinar's token, List webinar templates, Get webinar's session branding, Get webinar tracking sources and Get live stream details.